**Can `tool_reference` point at an MCP tool by its combined name?**

*In a `tool_addition` block on the Claude beta Messages API, I planned to use `tool_reference` with the server name and tool name joined by an underscore. That should work for MCP tools, right?*

It won't, because `tool_reference` does not accept the composed `{server}_{name}` form that the server assigns to MCP-resolved tools. Use `mcp_tool_reference` or `mcp_toolset_reference` for those.

A `tool_reference` names a single tool by the name the model uses to call it. That tool is either declared in `tools` or defined by an earlier `tool_addition` block, and referring to a tool defined earlier in `messages` needs the `inline-tools-2026-09-15` beta. The `name` must match `^[a-zA-Z0-9_-]{1,128}$`.

```json
{"type": "tool_reference", "name": "get_weather"}
```